Reviewing a plugin for his company's sales team, a systems administrator wants to see which of its tools deal with an individual company. The Claude marketplace listing for Draup for Sales, Draup's account intelligence plugin for B2B sellers, names its tools, and the account-level ones share the prefix `accounts_`. They include:

```
accounts_customers_summary_v3
accounts_financials_forecast_v3
accounts_financials_revenue_by_region_post_v3
accounts_financials_revenue_rnd_timelines_v3
accounts_get_skills_architecture_v3
accounts_hiring_timeline_v3
accounts_talent_flow_workforce_trends_v3
```

The names group by topic: three of these begin with `accounts_financials_`, and others refer to customers, skills, hiring and talent flow. All seven end in `_v3`. The prefix lets him separate them from the plugin's industry-level tools, which begin with `ecosystem_`. Draup's listing also states that the connector is read only and never changes anything in a user's Draup account.